Skills requests on the Claude API (beta) need patience when they generate documents. A Skill is a package of instructions and code, and producing an Excel, PowerPoint or PDF file with one involves code execution and file creation, typically 40 seconds to 2 minutes. The Claude Cookbook tutorial of October 14, 2025 warns against interrupting a running notebook cell and says to let it complete fully. It also recommends beginning with minimal examples to verify the setup, then adding features incrementally.